**I'd guess missingCounterMatchedTransfers=true in a TRES ledger link shows transfers that have a matching counter transfer. And how do I get only pending items or only outflows?**

That guess is reversed. In the `tres-ledger-link` skill of the TRES Finance plugin for Claude Code, `missingCounterMatchedTransfers=true` means no counter transfer, `false` means the transfer has one, and `all` is the default. For pending items, use `transactionView`, which takes `readyPending` (the default), `onlyReady`, `onlyPending` or `onlyDeleted`. Direction comes from `balanceFactor`, where `1` is inflow and `-1` is outflow, typically given as a single value. A further parameter, `transactionType`, takes any of `isManual` and `onlyPlug`. Pending outflows would be:

```
?transactionView=onlyPending&balanceFactor=-1
```